**I set `allowed_roots` and `read_only_roots` on `AgentToolContext`, so the agent in my self-hosted Managed Agents sandbox can't touch anything else on the box. Correct?**

That is not correct. Those two options are a guardrail for the file tools only. `AgentToolContext` limits `read`, `write`, `edit`, `glob` and `grep` to the working directory plus `allowed_roots`, and it makes `write` and `edit` refuse paths under `read_only_roots`.

The `bash` tool is outside that confinement. A directory listed in `read_only_roots` is protected from `write` and `edit`, but the list does not stop a shell command from changing it, and `allowed_roots` does not limit where shell commands go. In a self-hosted environment, bash runs inside your own container, on infrastructure you control.